**Already returned my tool result, then got `requires_action` anyway. Send it again?**

*Claude Managed Agents, no async tools. I reply the moment the custom tool event comes in.*

Don't resend. Replying early is fine in Claude Managed Agents (beta): for an allowed call, you can send `user.custom_tool_result` as soon as `agent.custom_tool_use` arrives, without waiting for `session.status_idle`. In a session without async tools, the session still emits an idle event with a `requires_action` stop reason for that call, and your client can ignore it.

If you do send a second result for the same call, the server accepts it, but it has no effect. That also means a second result can't be used to correct the first one.